# Three events that a C# client sends to a Managed Agents session

Traffic from an application to a Claude Managed Agents session (beta) goes through one method in the C# SDK. `client.Beta.Sessions.Events.Send` accepts a session ID and a list of `BetaManagedAgentsEventParams`, so a small helper serves every case:

```csharp
using Anthropic.Models.Beta.Sessions.Events;

Task Send(BetaManagedAgentsEventParams e) =>
    client.Beta.Sessions.Events.Send(session.ID, new() { Events = [e] });
```

**A user message** gives the agent its instructions. The type is `BetaManagedAgentsUserMessageEventParams`, and its `Content` holds `BetaManagedAgentsTextBlock` items. The event stream must already be open when it goes out.

**A tool confirmation** answers a call that has paused because its evaluated permission is `"ask"`. That can happen with `BetaManagedAgentsAgentToolUseEvent`, with `BetaManagedAgentsAgentMcpToolUseEvent` (which names its server in `McpServerName`) and with `BetaManagedAgentsAgentCustomToolUseEvent`.

```csharp
await Send(new BetaManagedAgentsUserToolConfirmationEventParams
{
    ToolUseID = call.ID,
    Result = "deny", // or "allow"
});
```

**A custom tool result** reports the output of a custom tool, which is a tool that your own code runs.

```csharp
await Send(new BetaManagedAgentsUserCustomToolResultEventParams
{
    CustomToolUseID = call.ID,
    Content = [new BetaManagedAgentsTextBlock { Text = string.IsNullOrEmpty(text) ? "(no output)" : text }],
    IsError = failed,
});
```

In that snippet `call` is the tool-use event, `text` is the tool's output and `failed` records whether it threw. Empty output is replaced by a placeholder. After an exception, `text` carries the failure message and `IsError` is `true`. The agent reads this message, so it should say what went wrong.

The ID property differs between the last two types: a confirmation uses `ToolUseID`, and a result uses `CustomToolUseID`. Both receive the call's `ID`.